**Q: Hi! My vault credential has several metadata keys. I'd like to change one and drop another through the Claude API, but I'm nervous about wiping the rest. Do I have to send them all?**

You only need to send the keys that change. The `metadata` parameter of the beta Update a Credential endpoint (`POST /v1/vaults/{vault_id}/credentials/{credential_id}`) is a patch. Setting a key to a string upserts it, which means the key is added if missing and overwritten if present. Setting a key to null deletes it. Any key you omit is preserved.

```json
{
  "metadata": {
    "environment": "production",
    "owner": null
  }
}
```

This example sets `environment` to `production`, removes a key named `owner` and leaves all other keys untouched.